Freelance illustrators upload client contracts to an invoicing app and receive a summary written by Claude. Support messages keep arriving with questions like "what does indemnify mean?" The same summaries drew no complaints when the app's outside lawyer tested them.

The criterion at stake is readability, and it depends on who is reading. A legal summary should be clear and easy to understand. When the audience is not made up of legal experts, the summary should leave out legal jargon that could confuse them. The lawyer's approval said little about illustrators because the lawyer already knew the vocabulary.

The developer makes two changes. The prompt now tells Claude that readers are illustrators without legal training and asks for everyday wording in place of jargon. Test summaries also go to a few illustrators, since they are the audience whose understanding the criterion measures.